The permission outcome of a custom tool call is something a self-hosted sandbox worker in Claude Managed Agents (beta) should act on. Custom tools are the tools your own code runs. The SDK worker acts on the outcome of each such call, but this holds for certain SDK versions only. If you build the worker yourself instead of using the SDK worker, give it the same per-call behavior.